`tracerProvider` and `traces.contentMode` are two settings inside the `openTelemetry` option of the Anthropic TypeScript client constructor. The first names the OpenTelemetry tracer provider for that client. The second selects a content mode, `"content"` in this example. Note the nesting: `tracerProvider` sits directly in `openTelemetry`, while `contentMode` is one level deeper, inside `traces`.

```typescript
import Anthropic from "@anthropic-ai/sdk";

const client = new Anthropic({
  openTelemetry: { tracerProvider: provider, traces: { contentMode: "content" } },
});
```